CMO Studio is a plugin listed in the Claude marketplace. Its purpose is to put apps online from Claude Code, Cursor or any other AI agent. According to its listing, the plugin brings four services together in one place: hosting, Postgres databases, file storage and transactional email. The listing presents these as a single offering for getting an app running online.